**A coworker found my slide deck in Claude and I never sent it to her. How?**

She may have found it on Explore. Explore is a beta page, available on the web and in the Claude desktop app, where coworkers browse shared artifacts (the decks, docs, and other work Claude builds beside a chat). An artifact shared with everyone in your organization, an option on Team and Enterprise plans, may be listed there.

To take your deck off that page, open Share on the artifact and turn off Show on Explore. After that, coworkers need the link to find it. The deck is still shared with the organization, though, so if only a few people should see it, share it with just them.